`tool_choice` affects the size of the system prompt that the Claude API automatically adds to enable tool use. For requests with at least one tool, the token counts are:

| Model | `auto` or `none` | `any` or `tool` |
| --- | --- | --- |
| Claude Opus 5 | 286 | 406 |
| Claude Haiku 5.5 | 286 | 406 |
| Claude Opus 4.8 | 290 | 410 |
| Claude Sonnet 5 | 354 | 474 |
| Claude Opus 4.7 | 675 | 804 |

These tokens are added to the request's normal input and output tokens.